Testing a forklift-training simulator involves entering a scenario title, confirming it, and keeping a control pressed while the vehicle rolls. The developer sees a field called `text` in all three calls and handles it identically, so the word "Return" ends up in the title box.

The keyboard members of the Claude API's computer use toolset (`computer_toolset_20260801`, supported on Claude Opus 5.5) read `text` in different ways:

| Member | Example input | Meaning |
| --- | --- | --- |
| `type` | `{"text": "Loading bay drill"}` | A literal string entered at the current keyboard focus |
| `key` | `{"text": "Return"}` | A key or combination to press |
| `hold_key` | `{"text": "w", "duration": 5}` | A key or combination kept down for that many seconds |

For `key` and `hold_key`, combinations are joined with `+`, as in `"ctrl+s"` or `"alt+Tab"`. The handler should branch on the member's name before it interprets `text`.